Adam Ward, the Anthropic field marketer who built a weekly sales digest with Claude Code, recommends a safeguard for automated output that is shared with other people: route the early runs to yourself first. The purpose, as he explained in an article dated August 24, 2026, is to catch the errors before anyone else does. The recommendation belongs to his first best practice for getting started, which is to begin small with a task you already do manually.